**Avoiding name collisions between MCP extensions**

Two authors could easily pick the same name for a Model Context Protocol (MCP) extension. To keep identifiers from colliding, an author takes a domain they own or control and reverses it, as Java developers do for packages. The owner of `example.com` would therefore name an extension like this:

```
com.example/websocket-transport
```

The reversed domain is the vendor prefix. SEP-2133, the Final proposal created 2025-01-21, stated this convention at the SHOULD level, and it does not reflect later protocol changes.